**Q: Quick status check: are Cowork session transcripts via the Compliance API still a beta feature?**

No. On August 26, 2026, the Compliance API's session endpoints, the ones used to retrieve session transcripts, left beta for two kinds of sessions: Cowork and Claude Code.

Don't read that as covering every Claude product. The same August 26 update extended the local session endpoints (for sessions on users' machines) to Claude Science and to Claude for Microsoft 365, and that extension shipped in beta for Claude Enterprise organizations. Cowork and Claude Code transcripts were the part that graduated, while those two additions started out as beta on the same day.